**I'm new to video formats. What's a simple way to dump Zoom's raw frames to disk on Windows?**

Append each frame's three planes to a binary file. Zoom's raw video is YUV420, where Y holds brightness and U and V hold color. The `SaveToRawYUVFile` function in the Windows raw video capture guide of the partner-built Zoom plugin (Anthropic's knowledge-work-plugins repository) does it this way, where `data` is a `YUVRawDataI420*` frame:

```cpp
std::ofstream outputFile("output.yuv", std::ios::out | std::ios::binary | std::ios::app);
size_t ySize = data->GetStreamWidth() * data->GetStreamHeight();
size_t uvSize = ySize / 4;
outputFile.write(data->GetYBuffer(), ySize);
outputFile.write(data->GetUBuffer(), uvSize);
outputFile.write(data->GetVBuffer(), uvSize);
```

The planes go in the order Y, U, V. Y takes width × height bytes, and U and V each take one quarter of that.